**Q: If one CAD variant blows up at the edge of my parameter range, does `design-space-explore` kill the whole run?**

No. The variant manifest contract in the claude-for-manufacturing plugin (GitHub repository anthropics/claude-plugins-official) treats regeneration failures as normal, not a bug. The manifest is the table of design variants that the `design-space-explore` skill hands to `trade-study-report`. When geometry self-intersects or a feature fails to rebuild at a range extreme, the batch does not abort. The failure becomes its own row with `status: regeneration_failed` and a `status_detail` giving the reason, as in the contract's worked example:

```yaml
- variant_id: V-005
  parameter_values: { wall_thickness: 5.0, rib_count: 4 }
  status: regeneration_failed
  status_detail: "Rib fillets self-intersect at 5.0 mm wall with 4 ribs; feature Fillet3 failed to rebuild."
```